**How the tunnel check works in Claude Enterprise**

An MCP tunnel in Claude Enterprise trusts the certificate authorities (CAs) listed under **Certificates** on its page. During the response to a compromise, a procedure called "check each tunnel" tests whether those certificates, and the tunnel's tokens, all belong there. Two people share the work. The engineer who runs the tunnel stack writes down every CA that should be present. An Owner then holds that list against the tunnel's page and examines each token.

The check begins when another step of the response sends the team to it. One trigger is a possibly compromised Owner account. In that case the account is secured before anything else, and the check then runs on each active tunnel in the organization.

The comparison looks for an *unknown* certificate or token. The word has a two-part definition: no cluster or host uses the item, and no Owner recognizes it. The Owner revokes an unknown item, with one exception. When a running proxy might still serve a CA whose fingerprint was never recorded, and every condition of that allowance is met, no certificate on the tunnel is revoked. Whether or not the revoke happens, the team treats the finding as a compromise and responds to a compromised MCP tunnel.

Once the comparison is finished, the team returns to the step that called for it. More than one step of the response can call for the check, but a tunnel that has already failed it doesn't need to be checked again.